**A sliding window that drops the oldest turn on every request should be harmless, right? The recent messages don't change.**

On Claude models with preserved thinking, such as Claude Haiku 5.5 and Claude Opus 5.5, it isn't harmless. Cutting older turns changes what came before the turns you keep, so their thinking becomes invalid, and every fresh cut invalidates it again. A window that slides constantly is the pattern to avoid: cut seldom, and take a large step when you do.

Whenever your own code trims turns or writes the summary, either strip the thinking blocks from the kept turns or send `"drop_block"`. Otherwise the Claude API request fails the prefix check and can get a 400 error. If bulky old tool results are what you want gone, context editing is the feature for clearing them.